"Where do we actually agree to this?" asks the operations lead at a school-timetabling company, who has been hunting through Claude Console settings for a contract covering the districts it serves.

The agreement lives in the Verification Portal at portal.anthropic.com. For Enterprise Frontier Safeguards (EFS) on Claude Platform, an Organization Admin accepts the current terms on the **Enterprise Frontier Safeguards** card, if that hasn't been done already. That one set of terms covers the company's own use of EFS as well as its customers' use. Any other terms card in the portal belongs to separate terms.

After accepting, the admin follows the card's setup steps until they lead to the Claude Console. Several portal choices are hard or impossible to reverse, so the admin first makes sure that the card mentions customers or that **Customer use** is chosen.